**`CLAUDE_CODE_OAUTH_TOKEN` and the agent view supervisor**

`CLAUDE_CODE_OAUTH_TOKEN` is an environment variable that Claude Code can authenticate with, and it affects how you repair a background session showing `Not logged in`. The repair stops the supervisor (the process that hosts background sessions) with `claude daemon stop --any --keep-workers`, then starts a fresh one with `claude agents`. If you authenticate through this variable or another environment variable, that `claude agents` command must come from a shell where the variable is set. Afterward, `claude respawn <id>` restarts the session. Agent view is in research preview.